The Guardz plugin for Claude gives users three ways to examine their clients' Guardz security data. They can review security posture, they can search for incidents and issues and then investigate them, and they can explore enrolled devices and affected users. Each of these applies across the user's client portfolio, meaning the full set of clients whose Guardz data is brought into Claude.